A ticket classification prompt for Claude holds the text of the support request and asks for two outputs in a fixed order. First comes a one-sentence summary of the request in `<summary>` tags. The classification label follows in `<intent>` tags. The prompt can end with a reminder of the order and of the limit on output:

```text
Remember to always include your one-sentence summary before your intent output. The summary should be enclosed in <summary> tags and the intent in <intent> tags. Return only the summary and the intent.
```